A toy manufacturer's engineer has already confirmed the key and its scopes, but a request about Claude's Slack setup is still refused with `403`, and the response has no error code to look up. The Claude Tag API, a beta for Claude Enterprise organizations, has two causes to check in that case.

The first is where the request came from. If it was sent from a Claude sandbox with restricted network access, it should be sent from outside the sandbox.

The second is encryption. In an organization that uses a customer-managed encryption key (CMEK), any request for the repositories, plugins, credentials or domain entries of a Claude Tag Bundle can return `403`. That includes reads, so a refused list request fits this cause. The engineer asks the company's Anthropic account team which restrictions on Bundle changes apply.